**Why a developer can run Claude Code without the organization's console settings**

A developer can open Claude Code in a terminal or in VS Code with a personal API key, a Claude login, or their own provider and have no organization console settings in effect. This is possible after signing out of the organization, or when the developer never signed in. Settings applied at sign-in work as a client-side control and aren't a security boundary, and the Enterprise Admin Console alone has no way to make the sign-in mandatory.